Developers who want further material on building custom meeting layouts with Zoom Layers API immersive mode are sent to two outside links by the Zoom plugin in anthropics/knowledge-work-plugins. For documentation, it gives the Layers docs at https://developers.zoom.us/docs/zoom-apps/guides/layers-api/. For a sample app, it points to https://github.com/zoom/zoomapps-customlayout-js, the GitHub repository `zoom/zoomapps-customlayout-js`.